**Completion executor: duties and overflow behavior**

The completion executor is the executor that each Anthropic Java SDK client uses for asynchronous Claude API calls. It starts the requests and processes their responses. Once a call completes, it also runs the callbacks chained onto the call's future with methods such as `thenApply`. The default has up to 64 threads. If all 64 are occupied, for example by callbacks that block, new work runs on whichever thread submits it. That can block the thread that made the call or one of the HTTP client's threads.